Rubrik Code Guardian reviews a secure copy of GitHub or Azure DevOps repositories for multi-step attack paths, using frontier AI models from Anthropic. Anthropic named it among the November 4, 2026 additions to Claude Marketplace, its catalog of partner agents and products. By Anthropic's account, it helps security and engineering teams rank issues by severity and turn confirmed critical ones into tracked tickets.